# Worked Example: Finding the Authentication Boundary

Consider a hypothetical server examined under the Early Reachability Audit of the Claude Security plugin for Claude Code. The server supports a password check and an anonymous login, authentication is off by default, and one message decoder is active only when an option is set.

**Where is the boundary?** The audit defines the authentication boundary as the code point where the peer's identity is established under the program's own model: the first successful credential check, key verification or session validation. Here that is the successful password check. Everything executable from input acceptance up to that point is pre-authentication, and that includes the password-checking code itself. A path qualifies when some execution reaches it before any mechanism has succeeded, because the attacker chooses the mechanism or engages none.

**Does anonymous login count as crossing?** It does not. A mechanism satisfiable without a secret, whether anonymous, null or "none" authentication, leaves the peer on the near side of the boundary. A handler protected only by the anonymous login is pre-authentication code.

**What about authentication being off by default?** Configuration decides whether this boundary exists at all, so it is recorded as configuration-created. Measurements are reported twice: once under the default configuration, and once under the boundary-maximizing configuration, meaning the one that enables the strongest authentication the program supports.

**Can the optional decoder be skipped?** No. Reachability is computed regardless of configuration, so the branch behind the option is treated as takeable. The option is recorded as metadata on the path and is never used to prune it. The audit's reasoning is that the operator, not the attacker, chooses the configuration, and deployments in the field run all of them.